A hobbyist named Tomás is writing his own Model Context Protocol (MCP) client to talk over stdio to a local server that indexes his photo library. He wants a Stop button, and he has been wondering what message to put on the wire when it is pressed.

In MCP version 2026-07-28, the answer is a JSON-RPC notification with the method `notifications/cancelled`. Its `params` carry `requestId`, the ID of the request to cancel, and optionally `reason`, a string that can be logged or displayed:

```json
{
  "jsonrpc": "2.0",
  "method": "notifications/cancelled",
  "params": {
    "requestId": "123",
    "reason": "User requested cancellation"
  }
}
```

Tomás replaces `"123"` with the ID of the indexing request he issued earlier. He may leave out `reason`. This message is what stdio needs; on Streamable HTTP a client closes the SSE response stream instead.